**Code review: a cURL export script for the Claude Code Analytics API**

The submitted script pulls one day of Claude Code metrics from the Claude Code Analytics API, which is part of the Admin API. The author plans to set `WORKSPACE_KEY` to a workspace key.

```bash
curl "https://api.anthropic.com/v1/organizations/usage_report/claude_code?\
starting_at=2025-09-08&\
limit=20" \
  -H "anthropic-version: 2026-10-21" \
  -H "x-api-key: $WORKSPACE_KEY"
```

**Credential.** A workspace key won't work here, and neither will any other key scoped to a single workspace. Switch to a Console Admin API key.

**Pagination.** The script reads one page of 20 records and stops. The API uses stable cursor-based pagination: take `next_page` from the response and send it as `page`, keeping `starting_at` in the request. Treat the cursor as opaque and pass it back exactly as received.

**User-Agent.** Since this is an integration, add a User-Agent header so Anthropic can better understand usage patterns.

The follow-up request should look like this:

```bash
curl "https://api.anthropic.com/v1/organizations/usage_report/claude_code?\
starting_at=2025-09-08&\
page=page_MjAyNS0wNS0xNFQwMDowMDowMFo=" \
  -H "anthropic-version: 2026-10-21" \
  -H "x-api-key: $ANTHROPIC_ADMIN_KEY" \
  -H "User-Agent: YourApp/1.0.0 (https://example.com)"
```

**Scope.** The ticket also asks for Claude Code activity of claude.ai users in our Claude Enterprise organization. That activity comes from the Claude Enterprise Analytics API, which authenticates with an Analytics API key instead of an Admin API key, so it needs a separate call with a separate credential.